Some turns in a car-maintenance chat involve fetching a service manual, and others are plain answers. The TypeScript developer wants to tag the fetched manual text for caching and needs a loop that handles both kinds of turn.

The TypeScript SDK's tool runner (beta) supports editing tool results before Claude receives them, and the pattern has three checks. Call `generateToolResponse()` only when `message.stop_reason === "tool_use"`, and use `null` otherwise. Confirm that the content is not a string before iterating it. Edit only blocks of type `tool_result`.

```typescript
const runner = client.beta.messages.toolRunner({
  model: "claude-opus-5-6",
  max_tokens: 1024,
  tools: [fetchManual],
  messages: [{ role: "user", content: "When is the timing belt due?" }]
});

for await (const message of runner) {
  const toolResultMessage =
    message.stop_reason === "tool_use" ? await runner.generateToolResponse() : null;

  if (toolResultMessage && typeof toolResultMessage.content !== "string") {
    for (const block of toolResultMessage.content) {
      if (block.type === "tool_result") {
        block.cache_control = { type: "ephemeral" };
      }
    }
  }
}
```

Here the edit enables prompt caching, and the runner appends the modified result.